Yusuf's event-planning agent spans several requests: Claude's script asks for the attendee list, waits for the answer, then asks for more. He needs each follow-up request to continue in the same running environment.

Programmatic tool calling (PTC) in the Claude API lets Claude's code call tools from a code execution container. In the Claude Cookbook's Python example of November 24, 2025, the response reports that container's ID (prefix `container_`) in `response.container.id` and its expiry time in `response.container.expires_at`. A stateful multi-turn workflow such as Yusuf's stores the ID and passes it back through the beta messages API:

```python
response = client.beta.messages.create(
    **request_params,
    betas=["advanced-tool-use-2025-11-20"],
    extra_body={"container": container_id} if container_id else None,
)
if hasattr(response, "container") and response.container:
    container_id = response.container.id
```

Here `container_id` starts as `None`, and `request_params` holds the model, `max_tokens`, tools and messages. Single-turn workflows do not need to pass the ID. If the container expires, the workflow must be restarted.